**Watching a skill work and finding familiar skills first**

Seeing tool uses appear live during execution tells a Claude Code user what a skill is doing. Getting recently and frequently used skills ahead of others in the suggestions makes familiar ones easier to reach. Both behaviors, the progress display during skill execution and the usage-based priority for skill suggestions, arrived on January 7, 2026 in version 2.1.0 of Claude Code.